Some keys used with the Claude API's Plugins API, which serves Claude Enterprise organizations only, have no organization of their own. When such a key retrieves a plugin marketplace, the request always has to state which organization to read, by UUID or by an ID prefixed `org_`. It does so through `organization_id`, the otherwise optional query parameter of Get Plugin Marketplace at `GET /v1/organizations/plugin_marketplaces/{marketplace_id}`.